**I'm new to Claude Code and tried a cloud session at work. It said something about my organization's policy. Did I misconfigure something?**

If this is the message, the cause is an organization setting:

```text
Cloud sessions are disabled by your organization's policy. Contact your organization admin to enable them.
```

Your organization has a policy named `allow_remote_sessions`, and it is turned off. While it's off, cloud sessions are unavailable, and so are the Claude Code commands that depend on them. You can keep working in a local session, and the message points you to your organization admin for enabling cloud sessions.

Check the ending of the message, though. A version that names a credential and ends with `Cloud sessions use your claude.ai login.` is a different case: the policy checked belongs to the organization that issued that credential.